**My helper function builds Sonnet and Haiku model IDs for Google-managed Claude by lowercasing the name and swapping in hyphens. Will that break on any of them?**

Yes, on Claude Haiku 4.5. Claude Models on Google Cloud (Google managed) identifies it as `claude-haiku-4-5@20251001`, with an `@` and a date that your function won't generate.

The rule does hold for these five Agent Platform IDs:

- Claude Sonnet 5.6: `claude-sonnet-5-6`
- Claude Sonnet 5.5: `claude-sonnet-5-5`
- Claude Sonnet 5: `claude-sonnet-5`
- Claude Sonnet 4.6: `claude-sonnet-4-6`
- Claude Haiku 5.5: `claude-haiku-5-5`

The deprecated Claude Sonnet 4 is a second exception, at `claude-sonnet-4@20250514`. A lookup table of the exact strings covers every case.